**I've been looking at the Image Upscaler plugin on the Claude marketplace, and I'm guessing a 4x enlargement is one of those jobs where you submit it and come back an hour later. Is that about right?**

Not according to its listing. The Claude marketplace page for Image Upscaler says, "The larger file is generated in seconds." Image Upscaler takes an image from your MegaScenes library and enlarges, enhances and sharpens it to 2x or 4x, and the listing's timing statement covers that larger file without separating the two sizes. Treat it as the listing's own claim about speed. It gives no exact number of seconds, so "in seconds" is as precise as the published figure gets.